Halfway through a three-hour board workshop, the minutes-taking bot that Kwame maintains dropped out of the call and never came back. He needs code that reacts when the bot is cut off without asking to leave.

For unexpected disconnection, the meeting-bots guide in the partner-built Zoom plugin for Claude uses `onMeetingStatusChanged`, the Zoom Meeting SDK callback that reports the meeting's status. The handler checks for two values, `MEETING_STATUS_ENDED` and `MEETING_STATUS_FAILED`. On either one it runs cleanup, and it can optionally schedule a reconnect:

```cpp
void onMeetingStatusChanged(MeetingStatus status, int iResult) {
    if (status == MEETING_STATUS_ENDED || status == MEETING_STATUS_FAILED) {
        cleanup();
        if (shouldReconnect) {
            scheduleReconnect();
        }
    }
}
```

Cleanup always runs first, and the reconnect depends on the `shouldReconnect` flag. Kwame sets that flag for long sessions where the bot should try to rejoin.